Future counsel will reread the lessons from a closed matter, so an honest note serves them better than a bland one. "Misjudged likelihood — plaintiff firm was more aggressive than expected" outranks "resolved favorably." on this view. The comparison appears in Anthropic's claude-for-legal repository, where the litigation-legal plugin's matter-close skill requests a two- or three-sentence retrospective covering correct calls, misjudgments and anything the intake ought to have caught sooner.